Claude can update a career plan it has already made when priorities shift or a new opportunity turns up. The user shares the new job posting and asks for it to be worked into the plan. Claude analyzes the posting and revises the plan, keeping its structure intact while adapting the content. Claude Academy's example has a student who discovers UX writing roles and asks Claude to add that career path to their action plan.